A fleet with several operating systems may need a different helper location on each, yet a Claude Desktop on 3P plugin marketplace entry accepts a single path for its credential script. Administrators who use the Enterprise Admin Console handle this with per-group permission policies, which give every group of users a separate marketplace list. With device management, the profile or registry policy of each operating system carries that system's path. Only administrators should be able to change the install folder, for example one under `C:\Program Files` on Windows. The key that takes the path is `credentialHelper`.